Hana is tracking down odd behavior in a proxy she wrote, and she wants every Claude Code request to go out with no caching involved. Her first attempt was a script exporting four separate variables, one each for Fable, Haiku, Opus and Sonnet.

One variable covers all of them. Setting `DISABLE_PROMPT_CACHING` to `1` disables prompt caching in Claude Code for all models:

```bash
export DISABLE_PROMPT_CACHING=1
claude
```

It takes precedence over the per-model settings such as `DISABLE_PROMPT_CACHING_OPUS` and `DISABLE_PROMPT_CACHING_HAIKU`, so whatever those say, caching stays off while the global variable is set. Because Hana sets it in her shell, it lasts only for that terminal session, which suits a temporary experiment.